**Doesn't the employment-legal plugin treat a non-compete the same way no matter which state the hire is in?**

No. The cold-start-interview skill of the employment-legal plugin, in Anthropic's claude-for-legal repository, notes that restrictive covenants such as non-competes vary by state. Its example, in the skill's own words, is that "non-competes are unenforceable in California, fine in Florida." The remark comes up among the hiring questions, where Claude asks what is in the company's standard offer letter. It is the skill's short illustration of state variation, and the plugin's README says every output is a draft for attorney review and not a legal conclusion.